**Comparing the three Zoom Healthcare API operations**

The Zoom plugin, a partner-built Claude plugin in Anthropic's knowledge-work-plugins repository, inventories the Zoom Healthcare API in its rest-api skill. That inventory lists three operations, all of which deal with clinical notes and share the tag `clinicalnotes`. Each has a method, a path, a summary and an operation ID, the identifier given to that operation.

| Method | Endpoint | Summary | Operation ID |
|---|---|---|---|
| GET | `/clinical_notes/notes` | List clinical notes | `GetClinicalNote` |
| GET | `/clinical_notes/notes/{noteId}` | Get a Clinical Note | `GetaClinicalNote` |
| PATCH | `/clinical_notes/notes/{noteId}` | Update a Clinical Note | `UpdateClinicalNote` |

Three operations fit into two path templates because one template is used twice. The path `/clinical_notes/notes` has a single operation, the GET that lists notes. The path `/clinical_notes/notes/{noteId}` has two, and the method tells them apart: GET retrieves one clinical note and PATCH updates one.

By method, two of the operations are GET requests and one is a PATCH request. By path, the listing operation is the only one without the `{noteId}` placeholder.

The two GET operation IDs are easy to confuse, since they differ by one letter. `GetClinicalNote`, although its name is singular, belongs to the operation that lists clinical notes. `GetaClinicalNote`, with an "a" after "Get", belongs to the operation that fetches a single note. The update operation has the more distinct ID `UpdateClinicalNote`.